Elena has just spent a long session answering Claude's questions about her clinic-booking app and has saved the resulting description of its risks. She wants to go straight on to a full security scan in the same terminal, and her fingers are already typing the next command.

One step belongs in between. She used `/claude-security:threat-model`, the command of the Claude Security plugin for Claude Code that drafts a threat model and saves it, once she chooses **Yes**, as `.claude-security/threat-model.md`. When Claude finishes that job, she should enter this before running another command of the plugin:

```text
/clear
```

The rule covers any of the plugin's commands, whether she goes on to a scan, `/claude-security triage results.sarif`, or `/claude-security:attack-surface-analysis`. After `/clear`, Elena can start her scan. To be sure that it reads the new threat model, she names `.claude-security/threat-model.md` in the request.